Remote sessions in the Compliance API (Claude Enterprise only) are deleted together with their parent object. A cloud session that Claude started from a chat is deleted with that chat, even when the organization's custom conversation retention period is what deletes it. Sessions started by a scheduled task's runs are deleted with the task. A user who deletes a project in the new projects experience deletes its conversation and thread sessions too. Afterward the remote session endpoints no longer return the session, and the Compliance API cannot recover its transcript.